The `quote-build` skill in Anthropic's Claude for Manufacturing plugin gives Claude a two-part instruction for the case where its check finds that a requested delivery date can be met. Claude should say that the date can be met, and it should state what the date depends on. The usual dependencies, according to the skill, are material arriving and the current load holding.